**No suitable rule yet? Make one during creation**

Halfway through creating an MCP tunnel (research preview on Claude Platform) with programmatic access switched on, you may find that your organization has no Workload Identity Federation rule scoped to `workspace:manage_tunnels`. The Claude Console lets you add one on the spot by clicking **Create federation rule**. If a rule with that scope is already in place, you select it instead. Both choices are offered by the **Federation rule** picker.